Suppose a team running self-hosted sandboxes for Claude Managed Agents, which is in beta, thinks its worker's credential has been exposed. Waiting for Anthropic to confirm the leak is the wrong move: unusual usage patterns are detectable on Anthropic's side, whereas the compromise itself is something Anthropic cannot know. The team should revoke the credential at once and create a new one. The credential in question is the environment service key, `ANTHROPIC_ENVIRONMENT_KEY`, which lets a worker poll its work queue and return results to sessions.